**Can the batch list tell me how many requests in a batch failed, and where its results live?**

Yes to both. The example response for the Claude API's List Message Batches endpoint (`GET /v1/messages/batches`, documented in the beta API reference) shows a `request_counts` object and a `results_url` on the batch:

```json
"request_counts": {
  "canceled": 10,
  "errored": 30,
  "expired": 10,
  "processing": 100,
  "succeeded": 50
},
"results_url": "https://api.anthropic.com/v1/messages/batches/msgbatch_013Zva2CMHLNnXjNJJKqJ2EF/results"
```

Requests are tallied in five groups: `processing`, `succeeded`, `errored`, `canceled` and `expired`. Errors are counted apart from cancellations and expirations, so in this sample 30 requests errored while 10 were canceled and another 10 expired. The `results_url` follows the pattern `https://api.anthropic.com/v1/messages/batches/{batch id}/results`, with the batch's own `id` in the middle.